`client.beta.sessions.events.send` delivers an outcome (a rubric-graded task) to a Claude Managed Agents (beta) session that `client.beta.sessions.create` has just returned. In this Python example the rubric is inline Markdown held in `RUBRIC_MD`, and the loop is capped at five iterations.

```python
session = client.beta.sessions.create(
    agent=AGENT_ID,
    environment_id=ENVIRONMENT_ID,
    async_tools={"type": "enabled"},
    title="Financial analysis on Costco",
)

client.beta.sessions.events.send(
    session_id=session.id,
    events=[{
        "type": "user.define_outcome",
        "description": "Build a DCF model for Costco in .xlsx",
        "rubric": {"type": "text", "content": RUBRIC_MD},
        "max_iterations": 5,
    }],
)
```